A tea importer's tasting-note generator should reach the Claude API only when its Okta token carries a particular label, such as the name of the product line it serves. The developer had planned to write that check into the app's own startup code.

The federation rule can do the matching instead. In Workload Identity Federation (WIF), a federation rule's `match` block determines which Okta tokens Anthropic exchanges for an access token, and custom claims give it finer-grained scoping than the Client ID alone. A claim is a named value inside the token. The setup has two parts. In Okta, the developer adds the claim to the access token in the custom authorization server's **Claims** tab. In the Anthropic rule, the developer matches it with either the `claims` map or a `condition` written in Common Expression Language (CEL).